Nightly database copies have been piling up at a bike-share company whose fleet-rebalancing agents run on self-hosted Claude Managed Agents, and nobody has ever tried one. The team assumes that a real check needs a maintenance window, so it keeps postponing the job.

No outage is needed. Create a second database named `<database>_restored` beside the live one, load the backup into it, and delete it afterward. The deployment keeps serving requests the whole time. The backup passes if the load finishes with no error.

Stop at loading, and never start a server on the second database. A server there would run the backup's unfinished turns again and call the company's inference provider and MCP servers. If the deployment uses the Files API, that server could also delete stored files.